Anthropic's corporate development and investor relations (IR) team uses Claude Cowork to screen acquisition targets, according to Alice Fong's May 2026 article on the company's finance organization. It produces screening reports for three to four targets a day, built from notes and public data, and those reports are then rolled up into memos in minutes. Fong says the team's time goes to judgment and making the call, not to the first draft.